Enterprise Frontier Safeguards (EFS) is a beta feature whose scope is the workspace. Once it is turned on for a workspace on Claude Platform on AWS, it covers every request sent there, whichever model the request calls. An organization that wants only part of its traffic under EFS splits that traffic across separate workspaces. The Default Workspace is excluded and can't use EFS.